The Moda plugin for Claude offers two ways to change a design. A user can edit any element directly, or can ask Claude to revise the whole design. Moda's listing in the Claude marketplace compares the experience to two other design tools, stating: "Every layer stays under your control, like Figma or Canva." It also says that no design skills are needed.